A team that owns a service in the Model Context Protocol (MCP) project has a say before that service's setup or ownership changes, because such changes are to be agreed with the responsible owners. A takeover or required migration without their agreement is outside the scope of the MCP Infrastructure Working Group. That group's charter points it first toward gaps and repeated manual work, and says infrastructure that works well should be left in place.